Priya leads application security at a logistics company and wants something to keep checking the team's code for vulnerabilities between her manual reviews. Five engineers would use it, and she needs to know what to ask her administrator for.

Claude Security fits this need. It is a capability built into Claude, in beta for Enterprise plans, that continuously watches codebases for vulnerabilities, tracks each finding until it is fixed, and suggests patches for human review.

Her organization needs an active Claude Enterprise plan, and each Claude Security user needs a seat that includes Claude Code, so all five engineers need such a seat. If the company is on a seat-based Enterprise plan, usage credits must also be turned on. Once those are in place, an owner whose seat includes Claude Code enables the feature in Organization settings > Claude Security.